**Q: We set effort to `max` on every Claude Opus 4.7 call, on the theory that the top setting always gives the best answer. Any downside besides price?**

Yes, there is one. On some structured-output tasks, and on some tasks that are less sensitive to intelligence, `max` can make Claude Opus 4.7 overthink. The price argument is also weaker than it looks: for most workloads, `max` adds significant cost and returns relatively small quality gains.

Keep `max` for frontier problems. Effort (`output_config.effort` in the Messages API) determines how many tokens the model spends, and it's set on each request, so your calls don't have to share one level. For coding and agentic use, begin at `xhigh`, and go up to `max` only when your evals show measurable headroom at `xhigh`.